Three actions on the Claude Console's Data retention page permanently tie an AWS KMS key to a Claude Platform workspace. The workspace is picked in the dropdown at the top. The key is chosen under **Encryption key** and saved with **Save**. Finally, you tick a checkbox stating that you've read the CMEK documentation and click **Confirm**. Together they make up the attach step of customer-managed encryption keys (CMEK), after which removal and replacement are impossible and a deleted key means data Anthropic can't recover.